**Authentication in the Zoom AI Services API**

The Zoom AI Services API authenticates with a Build-platform JWT (JSON Web Token), according to the AI Services reference in the Zoom plugin, a partner-built Claude plugin in Anthropic's knowledge-work-plugins repository. The reference notes that this differs from the standard OAuth-centric paths found in most Zoom REST API product areas. It links to a companion file, `authentication.md`, for authentication details.